**Q: Our platform team gets nervous about letting an agent touch real systems. What controls come with Claude Managed Agents for that?**

Anthropic groups these controls under the name trusted governance, one of the capabilities included in Claude Managed Agents. It gives agents access to real systems with three things built in: scoped permissions, identity management and execution tracing. Anthropic lists scoped permissions and end-to-end tracing among the infrastructure that teams otherwise spend months building before they can ship a production agent. In Managed Agents they come as part of the product, and session tracing can be viewed in the Claude Console.